"Today's actions" is the fourth item on the Today panel of the morning-plant-pulse dashboard in Anthropic's Claude for Manufacturing plugin. For each entry it states the issue, the impact, the next step and the owner role. It also classifies the entry as one of three kinds: a decision, which is waiting on an approval; an investigation; or an observation. On a day with no pending decision, it reads "No decisions waiting today".